**Turning on prefix checks for an older account**

Q: Claude API account predates August 31, 2026. Want the thinking-block history check that newer accounts get on Claude Sonnet 5.5. How?

A: Opt in through a beta. The check is called prefix binding: a Claude Sonnet 5.5 thinking block is tied to the system prompt, `tools` array and earlier messages that produced it. Newer accounts get a 400 by default when that prefix changes. On an older account, send the `thinking-binding-controls-2026-08-01` beta header and set `thinking.block_binding.prefix_mismatch_behavior`. The value `"error"` rejects a request with a mismatched block, and `"drop_block"` drops the stale block and reports it in `input_transformations`. In the Python SDK, pass these to `client.beta.messages.create`:

```python
betas = ["thinking-binding-controls-2026-08-01"]
thinking = {
    "type": "adaptive",
    "display": "summarized",
    "block_binding": {"prefix_mismatch_behavior": "error"},
}
```